**Headers of Remove Workspace From Service Account**

Remove Workspace From Service Account, the endpoint of the Claude API's beta organization API that removes a service account from a workspace, accepts two optional headers. `anthropic-version` is a string, and `anthropic-beta` is an array of AnthropicBeta values. In a curl call, the version header looks like this:

```bash
-H 'anthropic-version: 2026-10-21'
```

Separately from these optional headers, the request needs an OAuth access token with the `org:admin` scope.